**Q: Got `agent lost its reply on all 6 attempts` in a Claude Code dynamic workflow. Will a longer stall window fix it?**

No. That error means each attempt's response stream went silent and a streaming idle watchdog ended the response first, before the stall window (how long Claude Code waits for an agent's output) ran out. `CLAUDE_STREAM_IDLE_TIMEOUT_MS` sets that watchdog's timeout.

A longer window suits a different error, `agent stalled on all 6 attempts`, where every attempt went the whole window without output. If the agent's work really keeps it silent that long, lengthen the window with `stallMs` on the `agent()` call or with `CLAUDE_ASYNC_AGENT_STALL_TIMEOUT_MS`.